`wordpress-lead-follow-up-builder`, a skill in the Claude marketplace plugin WordPress Lead Generation & CRO - Automations.app, drafts follow-up for WordPress inquiries, demos, quotes or downloads. Its drafts cover the confirmation, sales routing and consent-aware email sequences that carry defined stop rules. The skill also instructs Claude to verify the actual platform trigger.